List API Keys, an endpoint of the Claude Admin API, continues to show a Developer API key after it has been deleted, marked with `status: "archived"`. The `status` value also tracks the reversible actions in the Claude Console: a disabled key is reported as `"inactive"`, and a key that was re-enabled is reported as `"active"`.